"Upload everything in the current folder to the address in `TARGET`." That is the gist of a shell command that a digital signage company's agent wants to run. The reviewer checks the folder, sees this week's store banners, answers a phone call and then allows the command. Draft banners appear on the screens.

The company uses async tools in Claude Managed Agents (beta, header `managed-agents-2026-04-01`), so the agent's tool calls come from scripts, and other calls can continue while one waits for confirmation. In that time they can change files, the shell's working directory and its environment variables.

A confirmation covers the call's input. It doesn't cover the files or the shell state that the call reads. The reviewer approved the command's text, while the folder, its contents and the value of `TARGET` were all free to change before the call started.